# Declaring a context window with `CLAUDE_CODE_MAX_CONTEXT_TOKENS`

On an LLM gateway or another custom deployment, the context window that Claude Code assumes for a model ID can differ from the model's real window. The environment variable `CLAUDE_CODE_MAX_CONTEXT_TOKENS` declares the window to assume instead. Its value is a number of tokens, for example `400000`, and it belongs in the environment that starts Claude Code. Whether it is enough by itself depends on which of three kinds of ID the session uses.

**Unrecognized, with no `[1m]`.** The variable applies on its own, and proactive compaction continues at the declared window. For an ID such as `claude-sonnet-latest`, this needs Claude Code v2.1.324 or later.

**Unrecognized, containing `[1m]`.** The marker, in any casing, makes Claude Code assume a 1M window, and a declared value under 1M doesn't apply on its own. Adding `CLAUDE_CODE_DISABLE_1M_CONTEXT=1` makes Claude Code size the ID as it would the same ID without `[1m]`, so the declared value applies and proactive compaction is kept. If the declared window is above 200K, expect a warning that the 200K limit isn't enforced.

**Recognized.** When the ID resolves to a model Claude Code knows, the variable takes effect only together with `DISABLE_COMPACT`, which disables all compaction. An ID resolves this way when it contains a known Claude model name, as `anthropic/claude-opus-4-8`, `us.anthropic.claude-…-v1:0` and the dated `claude-sonnet-4-5@20250929` do. A `[1m]` marker doesn't change this: `claude-opus-4-8[1m]` resolves to Opus 4.8 even with `CLAUDE_CODE_DISABLE_1M_CONTEXT` set.

| Kind of ID | Also required |
| - | - |
| Unrecognized, no `[1m]` | Nothing |
| Unrecognized, with `[1m]`, value under 1M | `CLAUDE_CODE_DISABLE_1M_CONTEXT=1` |
| Recognized | `DISABLE_COMPACT` |